The Zoom Team Chat API is what the Zoom Plugin's API Selection Guide recommends for simple, user-level messaging. It suits sending simple text messages programmatically, sending notifications from scripts or CI/CD, and automating messages that should appear as sent by a specific user. The recommendation applies when interactive components such as buttons and forms aren't needed. An automated report reading "Daily sales report: $10,000" is one of the guide's examples.